# A skill keeps prompting although its name is allowed

When a Claude Code skill still prompts after its name was added to the allow rules, check where the skill comes from. Skills supplied by an MCP server are an exception to name-based approval, and no `allow` rule written for the skill's name removes their prompt. What Claude Code needs in this case is a rule for the MCP server that provides the skill.